**Why do large images cost more on Claude Haiku 5.5?**

*My screenshots haven't changed, but they use far more tokens than on Claude Haiku 4.5. I thought images were always shrunk at 1,568 pixels.*

That limit belongs to the standard image tier, used by Claude Haiku 4.5 and earlier Haiku models. Claude Haiku 5.5 is on the high-resolution tier, whose downscaling thresholds are higher:

| Model | Image tier | Downscales above (long edge) | Downscales above (visual tokens) |
| --- | --- | --- | --- |
| Claude Haiku 5.5 | High-resolution | 2,576 pixels | 4,784 |
| Claude Haiku 4.5 and earlier Haiku models | Standard | 1,568 pixels | 1,568 |

An image is downscaled when it exceeds either threshold. As a concrete case, a 2,000 by 1,500 pixel image takes about 2.5 times as many visual tokens on Claude Haiku 5.5 as it does on Claude Haiku 4.5.